**Is it true that the math reference file for the k12-check-for-understanding skill is Apache-licensed and credits Learning Commons as well as Anthropic?**

Both points are correct. The file `references/math.md` of that skill, in Anthropic's k12-teacher-skills GitHub repository, ends with this notice:

```
Copyright 2026 Anthropic, PBC · Copyright 2026 Learning Commons · SPDX-License-Identifier: Apache-2.0
```

It carries two copyright notices dated 2026, one for Anthropic, PBC and one for Learning Commons, and it identifies its license as Apache-2.0. The repository's README says that, where noted, materials were co-developed between Anthropic and Learning Commons, who collaborated to help Claude create classroom materials grounded in academic standards.